# Practice exam: workers and data on a self-hosted Claude Managed Agents server

A self-hosted Claude Managed Agents server offers the same API as Anthropic's hosted Managed Agents service. Workers are the processes that run an agent's built-in tools for an environment.

**1. You installed the server with the Kubernetes Helm charts. What worker setup must you do before the first session?**
None. The Helm charts create an environment and run its workers, and the quickstart stack does the same. Workers of your own are only for cases where those aren't enough.

**2. Your team wants a webhook to start a worker whenever work arrives. Assess the plan.**
It fails, because the server sends no webhooks. The other approaches used for self-hosted sandboxes carry over, with the same `ant beta:worker` commands and SDK workers.

**3. An agent should keep memory across sessions, and it runs on workers that you operate. What must those workers have?**
A writable `/mnt/memory` directory.

**4. Name the routes by which a spreadsheet can reach a session and a report can leave it.**
There are two: the sandbox's working directory and the Files API.

**5. You copy an SDK example and a cURL example from a hosted Managed Agents guide into a terminal where `ANTHROPIC_BASE_URL` and `ANTHROPIC_API_KEY` are set for your server. Which needs editing to reach the server?**
The cURL example. It names `https://api.anthropic.com`, which you replace with `$ANTHROPIC_BASE_URL`. SDK and `ant` CLI examples pick up the two variables. Depending on the feature, an example can still need a server setting or another change before it works.